Oskar's support agent has to keep answering when its model is too busy to respond. He has started writing a wrapper that catches failures, restarts on another model and later tries to switch back.

The Claude Agent SDK has this built in. `fallback_model` in Python, or `fallbackModel` in TypeScript, names a backup model. If the primary model is overloaded or unavailable, the session moves to the backup.

```python
options = ClaudeAgentOptions(
    model="claude-fable-5",
    fallback_model="claude-opus-5",
)
```

Switching back needs no code either. At the beginning of every user turn the primary is tried again, so once the outage ends the session is back on `claude-fable-5`. If Oskar ports the agent to TypeScript, the backup must differ from `model`, since an identical value throws an error at startup there.